**Claude Managed Agents: additions announced May 19, 2026**

Claude Managed Agents, a product on the Claude Platform, gained two additions in an Anthropic announcement dated May 19, 2026. The first was self-hosted sandboxes, which Anthropic released in public beta. The second was MCP tunnels, named for the Model Context Protocol (MCP), which Anthropic released in research preview. The two launched at different stages of availability, and teams that wanted to use MCP tunnels had to request access.